**What can I slice Claude organization usage by? Hoping to see it per product and per whoever made the calls.**

The beta Usage and Cost Analytics API reports by dimensions such as `model`, `workspace_id`, `api_key_id`, `service_tier`, `product` and `actor`. `GET /v1/organizations/analytics/usage` returns token and request counts, and `GET /v1/organizations/analytics/cost` returns cost in USD.

Name each dimension you want with `group_by[]`, up to five per request:

```
group_by[]=product&group_by[]=actor
```

Any dimension you didn't group by is `null` in the rows, so with the grouping above, `model` and `workspace_id` come back as `null`. All six dimensions listed here can't go in one request, because that exceeds the limit of five.